**Q: I want to define a typed struct for declined Claude API requests instead of guessing from samples I've captured. Is the shape documented, and does anything say at what point the refusal shows up?**

Both are documented in one place. Anthropic's "Refusal responses" reference for Claude Platform describes the fields of a refusal, which is what your struct should mirror, and it explains when a refusal arrives, which tells you where in your code the check belongs.

The same reference goes on to show how a refusal appears in batches, threads, compaction and Managed Agents, so consult it for any of those that you use. For the meaning of individual refusal category values, turn to the separate "Refusal categories" reference.